Starting a session is the check that confirms self-hosted Claude Managed Agents servers still work once they have been moved off PgBouncer's transaction mode, whether to session mode or to a direct database connection. Run the check only after any restart has completed. The move doesn't have to be permanent. When you have settled on release 0.20.0 for good, and PgBouncer is at 1.26 or later, the deployment can go back to transaction mode.